The Claude Platform on AWS, which Anthropic made generally available on May 11, 2026, runs authentication through AWS IAM and audit logging through CloudTrail. Customers use the AWS credentials and IAM policies they already have. Anthropic says this keeps teams within the tools and permissions they already manage when they build with Claude through AWS.